A rejected proxy certificate stops a request at the middle one of the three layers in an MCP tunnel. Anthropic is the party doing the rejecting, and the proxy is the component that reports it. Users of MCP tunnels on Claude Platform (research preview) can search the proxy's log output for `tls handshake failed` to confirm this kind of failure. The layer involved, between Anthropic and the proxy, is called inner TLS.